# Troubleshooting: A Linked App's Claude Requests Are Refused

**Applies to:** Claude Console organizations using linked billing (beta), where a third-party app runs Claude and Anthropic bills your organization for it.

Start on the Linked platforms page in the Console. It lists every linked app, shows each app's cost so far this month, and holds the controls for limits and unlinking.

**Cause 1: The app reached its monthly limit.** Compare the month's cost with the app's limit, which the Console calls a spend cap. If the app's page has no limit of its own, your default limit, if you set one, applies to that app individually. Requests resume when you raise the limit or when the month resets on the 1st (UTC). Enter whole US dollars. An app in testing needs a limit of $50 or less.

**Cause 2: The limit is $0.** That value rejects all of the app's requests. Set $1 or more.

**Cause 3: The organization's limit was reached.** The monthly limit under Spend limits applies alongside the per-app one, and hitting either stops requests.

**Cause 4: Nothing on the account can pay.** A remaining promotional balance may not help, because some promotional credits can't cover linked usage. One sign is a purchased balance that falls while the promotional one stays put. Add funds, and allow some time for the purchase to apply.

**Cause 5: The link ended.** The app shows as Unlinked. New calls usually stop within about 10 seconds of unlinking, while calls in progress complete and are billed to you. To restore service, approve the connection again. Earlier usage remains in Usage and Billing.